The Zoom Meeting SDK for Web has four requirements for enabling 720p video, as listed in the Zoom plugin's Meeting SDK web reference. First, contact Zoom Support to enable it on the account. Second, enable "Group HD" in Zoom profile settings. Third, make SharedArrayBuffer available through the COOP/COEP headers (`Cross-Origin-Opener-Policy` and `Cross-Origin-Embedder-Policy`). Fourth, have a solid internet connection and low CPU usage.